**Unresolved import for `EnvironmentCreateParams`**

*I put `EnvironmentCreateParams` in the same `use` block as my agent types and the compiler rejects it. I assumed all the Managed Agents types in the Rust `anthropic` crate shared one module.*

They are split by resource. Each type lives in the module that matches the beta resource it belongs to: `anthropic::types::beta::agents` for agents, `anthropic::types::beta::environments` for environments, and `anthropic::types::beta::vaults` for what `client.beta().vaults()` uses. Your imports need two paths:

```rust
use anthropic::types::beta::agents::AgentCreateParams;
use anthropic::types::beta::environments::EnvironmentCreateParams;
```

When you need a type whose name you don't know, check the crate's `api.md` and its source code, which list the exact bindings. That is more reliable than guessing a name from a pattern.